**Q: Someone told me the code-modernization plugin's proof step counts a skipped test as covering a rule. Still the case?**

Not anymore. That flaw showed up when Anthropic's Claude Code plugin was tried on JPetStore (Java and JSP), rebuilding it as a REST API. The proof step now flags five of that run's six critical rules as named only by tests that did not run.

In the same trial, the architecture review found two blockers, an order confirmation that could not be safely replayed and cart updates lost under parallel requests, and both were designed out. The independent check still returned NOT PROVEN, because 6 of 24 new comparisons with the old application differed and the development cases held no old-versus-new comparison yet.